`extra_body` adds an undocumented field to the body of a Claude API request made with the Anthropic Ruby SDK. Its siblings `extra_query` and `extra_headers` do the same for query parameters and headers, and all three sit under `request_options:`.

```ruby
anthropic = Anthropic::Client.new
anthropic.messages.create(
  max_tokens: 1024,
  messages: [{role: "user", content: "Hello, Claude"}],
  model: :"claude-opus-5-6",
  request_options: {extra_body: {my_body_parameter: "example"}}
)
```

When an `extra_` value shares its name with a documented parameter, it overrides that parameter. For security reasons, only trusted input data belongs in these options.